**Q: I manage eight reps and everyone preps differently, which makes their sheets hard to review. One rep tuned /call-prep in Claude Cowork really well. Is that stuck on her setup?**

No, she can share it with teammates. A customized `/call-prep` skill in Claude Cowork carries whatever was built into it, such as your discovery framework, your objection playbook and your sheet format. When it's shared, every rep walks into calls with the same prep, and you as the manager can read any rep's sheet the same way. The version from the Sales plugin is only the starting point, and the shared version is the one that holds your team's practices.